**Q: I want to compare the CA certificate attached to my Anthropic tunnel with a copy I have locally. What hash and format does Terraform report for it?**

Use the read-only `fingerprint` attribute of the `anthropic_beta_tunnel_certificate` data source in the Anthropic Terraform provider (public beta). It is a String holding the SHA-256 fingerprint of the certificate's DER encoding, written in lowercase hexadecimal. For a like-for-like comparison, your local value needs to match on all three points: the algorithm is SHA-256, the hashed input is the DER encoding of the certificate, and the hex digits are lowercase. A fingerprint printed in uppercase won't match as a plain string until the case is normalized.